A member of a Team or Enterprise organization may open Claude's + menu or Settings and find no Design system option, the beta feature that teaches Claude the company's brand. The first thing to check is a setting that the organization's owners control, and which is switched off from the start on Enterprise. It is the Design systems template, found under Organization settings > Artifacts.